**Choosing when an upgrade costs an uncached turn**

A running Claude Code session is never switched to a new version partway through. Background downloads by auto-update wait until the next launch to take effect, so the rebuild of the prompt cache that an upgrade typically causes arrives as one uncached first turn after a restart and does not surprise you during work. To decide for yourself when upgrades apply, set `DISABLE_AUTOUPDATER=1`.